**Got a GitHub token and a repo URL. Where do they plug in so a Claude Managed Agents session can see the code?**

They go into a `github_repository` entry in the `resources` array of `POST /v1/sessions`, sent with the `managed-agents-2026-04-01` beta header. The session body looks like this:

```json
{
  "agent": { "type": "agent", "id": "agent_abc123", "version": 1 },
  "environment_id": "env_abc123",
  "async_tools": { "type": "enabled" },
  "resources": [
    {
      "type": "github_repository",
      "url": "https://github.com/owner/repo",
      "mount_path": "/workspace/repo",
      "authorization_token": "ghp_...",
      "checkout": { "type": "branch", "name": "feature-branch" }
    }
  ]
}
```

`url` identifies the repository and `authorization_token` carries your token. `mount_path` says where the repo is mounted, and `checkout` picks the branch. The agent named in `agent` has to exist before you send this.